Switching Claude Code to fullscreen rendering, a research preview, involves a relaunch, yet you keep your place. The on-screen conversation survives, as do the effort level, the permission mode, and your latest `/model` selection. Several launch options also pass through: `--allowed-tools` and `--disallowed-tools` rules, `--agent`, `--agents`, `--append-system-prompt`, `--system-prompt-snapshot`, and whichever of `--chrome` or `--no-chrome` you started with, which preserves your Chrome integration choice. The command that performs this relaunch is `/tui fullscreen`.